**What `tracer.in_span("summarize_issues")` ends up containing**

`tracer.in_span("summarize_issues") do ... end` opens an OpenTelemetry span that belongs to the application, where `tracer` is the application's own tracer. When an Anthropic Ruby SDK call runs in the block, the trace has three nested levels. Level one is `summarize_issues`. Level two, inside it, is the SDK span. Level three, inside the SDK span, is the API span.

```ruby
tracer.in_span("summarize_issues") do
  # ... Anthropic SDK call ...
end
```